A theater stage manager, Colette, has a scanned equipment rental sheet where "Name" and "Date" share a line. Claude has produced a close-up of that line, and she asks what it is looking for in the picture.

FORMS.md, from the pdf skill in the anthropics/skills repository, specifies this for Approach B, which estimates field positions visually when a PDF is scanned or image-based. After cropping a region around a field's rough position, Claude examines the cropped image to determine precise coordinates. It identifies three things:

1. The exact pixel where the entry area begins, after the label.
2. Where the entry area ends, before the next field or the edge.
3. The top and bottom of the entry line or box.

On Colette's sheet, the space for the name begins after "Name" and ends before the date field.